**From a "web bible" to URL discovery: a sequence of events at Vercel**

Andrew Qu, Chief of Software at Vercel, the platform developers use to build and deploy web applications and agents, recounted these events in an interview with Anthropic. He dated them relative to one another and gave no calendar dates.

**Skills come out.** Anthropic published Skills as an open spec. Under it, know-how is packaged as a skill that an agent can use.

**A couple of months later: the first skill.** One night a Vercel web engineer decided to write down everything he knew about performance and making things feel fast, and he ended up with a "web bible." Posting it as docs on the blog felt too slow, and an MCP server felt too heavy for material that was basically documentation. Qu helped rebundle it as a skill with nested directories. It was announced as a React best practices skill and drew millions of impressions.

**skills.sh launches.** Qu built skills.sh as a registry on top of Anthropic's spec. Developers go there to discover agent skills, install them and pull a local copy into their own codebase.

**About a month after the skills.sh launch: URL-based discovery.** Someone at Cloudflare published a spec for finding skills by URL, at something like a `/.well-known/skills` path on a domain. Qu maintains a popular installer, `npx skills`, so he implemented the idea right away. In parallel, he watched it move up the official spec progression.

Qu cites this last step when explaining why he likes skills being open: anyone can contribute and the best ideas win. He said that if the author had been unable to share the idea and he had not seen it, the pattern for web discovery of skills would never have existed.